ISO 42001 is a certification for responsible AI, and Anthropic states that it was one of the first AI companies to achieve it. The claim appears in Anthropic's "Zero Trust for AI Agents" guide, in the phase of the agent implementation workflow on managing supply chain risks. There the guide advises organizations that are not running local large language models (LLMs) to consider where they are getting their AI services.